The `cold-start-interview` skill of the ip-legal plugin, in Anthropic's claude-for-legal repository, sets two marking rules for users who are registered patent agents. Outputs on patent prosecution matters before the USPTO are marked as privileged. Outputs on anything outside USPTO practice are marked `CONFIDENTIAL — NOT PRIVILEGED` and flagged to be brought to a supervising attorney before the agent relies on them. The skill presents this split as the actual scope of the patent agent-client privilege rather than a cautious default.